**Is the thread stuck on you or out of work?**

If nothing can move until you answer a call, the thread goes idle with `requires_action`, and the calls pending on you right then appear in the `stop_reason.event_ids` array. If the agent has no open script and has read everything, or if you interrupted it, the thread goes idle with `end_turn`. A stop such as the budget is a third route to idle. These outcomes apply to sessions that use async tools, a beta feature of Claude Managed Agents.